A Model Context Protocol (MCP) tool's result schema once had to be an object schema limited to two extra fields, as this earlier TypeScript definition shows:

```typescript
outputSchema?: {
  type: "object";
  properties?: { [key: string]: object };
  required?: string[];
};
```

Dropping the fixed `type` and opening the type to any key, with an optional `$schema`, produced the replacement:

```typescript
outputSchema?: { $schema?: string; [key: string]: unknown; };
```

The field stays optional. This newer `outputSchema` type comes from SEP-2106 (created 2026-01-06, Final), which does not reflect later protocol changes; those belong to the current MCP specification and changelog.